**Q: Where do background monitors get declared in a Claude Code plugin? If I also list some in the manifest, do they merge?**

A monitor is a background shell command whose output reaches Claude as notifications. The default place for monitors is `monitors/monitors.json`, which holds a JSON array of entries:

```json
[
  {
    "name": "error-log",
    "command": "tail -F ./logs/error.log",
    "description": "Application error log"
  }
]
```

You can alternatively use the `experimental.monitors` key in `.claude-plugin/plugin.json`, which accepts either that same array inline or a path to a JSON file. The two sources don't merge. When the manifest key is set, Claude Code reads it instead of `monitors/monitors.json`, so put every monitor you want in whichever place is in effect.